**Responding to "Limit of 10 tunnels reached" in claude.ai**

"Limit of 10 tunnels reached" has two possible responses for a Claude Enterprise Owner. You can ask your Anthropic account team about the limit, or you can remove an MCP tunnel that you don't use, working with the person who runs its tunnel stack. Removing a tunnel archives it, and archiving is permanent. The same responses apply to "This organization already has the maximum number of tunnels it may create".